**Choosing a guide for a TypeScript MCP server**

Someone writing a Model Context Protocol (MCP) server in TypeScript should first check which SDK package the project uses. If it already depends on `@modelcontextprotocol/sdk`, that is v1, and Anthropic's mcp-builder skill gives two routes: use the v1 guide, or migrate before going further. The v2 package is `@modelcontextprotocol/server`, which the skill's documentation calls the current stable release. Building on that package is the subject of the Node/TypeScript MCP Server Implementation Guide (SDK v2), kept in the mcp-builder skill of the anthropics/skills repository on GitHub.